**Grader crashed after the model answered. Was that free?**

*In my Claude app eval, the model call finished and then my grader threw an exception. No score came out, so I logged it as an error and left it out of the cost sum. Fair?*

Logging it as an error was right, but leaving it out of the sum undercounts. The call completed and was billed, and billed-but-failed spend is still spend.

When a call completes, put the attempt's `model` and `usage` on its row in the errors sidecar (`errors.jsonl`). Any spend accounting for the run then adds the usage from error rows to the usage from `results.jsonl`. If the case is re-run later and succeeds, its result supersedes the error row, but both attempts count in cost.